**`/performance-review`**

The `/performance-review` slash command belongs to Anthropic's HR Plugin, the people operations plugin for Cowork and Claude Code. It structures a performance review with three parts: self-assessment prompts, a manager review template and calibration prep.

```
/performance-review
```

According to the plugin's README, the command also helps structure feedback that is "specific, actionable, and fair."